**Q: Building a "show reasoning" panel that must work on several Claude models. On which ones will it be blank unless I opt in?**

It stays blank wherever `thinking.display` defaults to `"omitted"`. That covers Claude Opus 4.7, 4.8, 5, 5.5 and 5.6, Sonnet 5, 5.5 and 5.6, Haiku 5.5, Fable 5, 5.1 and 5.2, Mythos 5, 5.1 and 5.2, and Mythos Preview. These models return no thinking text until you set another value:

```json
"thinking": {"type": "adaptive", "display": "summarized"}
```

`"summarized"` needs no beta header and fills the blocks with summary text. Have the panel handle a missing block too, because when Claude skips thinking there's no block, whatever `display` says. Claude Opus 4.7 and 4.8 also leave thinking off when the field is absent.